"I'm shopping for car insurance. What does Acme offer?" gets a three-part answer in a sample dialogue from Anthropic's Python support chatbot for the Claude API. First comes a bulleted list of the five standard coverages, then one sentence on optional extras such as roadside assistance, and finally an offer to go deeper on any coverage. The coverages match those in the product information constant `STATIC_CAR_INSURANCE`, and the dialogue is `<example 3>` in the `EXAMPLES` string.